# Questions and answers: mandatory fields in two MCP 2026-07-28 types

The Model Context Protocol (MCP) schema writes its types as interfaces in which a `?` after a field name marks the field as optional. These questions apply that notation to two types in version 2026-07-28.

**What is the smallest valid `PromptArgument`?**
An object with a string `name` is enough, such as `{"name": "code"}`. The type describes an argument that a prompt can accept, and its other fields are optional: the strings `title` and `description`, and the boolean `required`.

**Is the field called `required` itself required?**
No. It is declared as `required?: boolean`. Its value tells a client whether the argument must be provided.

**Can a client omit `params` when asking for resources?**
No. `ListResourcesRequest`, the message a client sends to get the list of resources a server has, declares `params` without a `?` and gives it the type `PaginatedRequestParams`. The other three members are also mandatory: `jsonrpc: "2.0"`, an `id` of type `RequestId`, and `method: "resources/list"`.

**What goes inside `params`?**
This example request fills `params._meta` with three namespaced keys:

```json
{
  "jsonrpc": "2.0",
  "id": "list-resources-example",
  "method": "resources/list",
  "params": {
    "_meta": {
      "io.modelcontextprotocol/protocolVersion": "2026-07-28",
      "io.modelcontextprotocol/clientInfo": {
        "name": "ExampleClient",
        "version": "1.0.0"
      },
      "io.modelcontextprotocol/clientCapabilities": {}
    }
  }
}
```

The first key gives the protocol version as a date string. The second holds the client's name and version. The third carries the client's capabilities, which is an empty object in this request.